**I run marketing campaigns and I'm fairly sure the Zapier plugin in the Claude marketplace mentions Google Ads and Facebook Lead Ads by name. Is that correct, and what else does it name?**

That is correct. The Zapier plugin listing in the Claude marketplace names both among the services for which it offers triggers and actions. Triggers are the events that start an automation, and actions are the steps that get carried out. The listing names eight items in this order: Facebook Lead Ads, Typeform, LinkedIn, Instagram, YouTube, Google Ads, Telegram, and webhooks. These eight are a small part of the coverage that the listing claims, since its headline description says the plugin automates workflows across 10,000+ apps and its body text says 8,000+ apps.